**`anthropic.messages.create({ stream: true, … })` in the Anthropic TypeScript SDK**

`anthropic.messages.create({ stream: true, … })` returns an async iterable of the chunks in a streamed response. It is the alternative to `anthropic.messages.stream()`, and it uses less memory. The most notable reason is that it does not accumulate a message object for you: code that calls it receives the chunks one by one and does not get an assembled message from the SDK.

```ts
import Anthropic from '@anthropic-ai/sdk';

const anthropic = new Anthropic();

const chunks = await anthropic.messages.create({
  stream: true,
  model: 'claude-sonnet-5-6',
  max_tokens: 1024,
  messages: [{ role: 'user', content: 'What are the first 3 prime numbers?' }],
});

for await (const chunk of chunks) {
  console.log(chunk);
}
```